`BetaManagedAgentsSchedule` is an object in the Claude API's beta Deployments API that represents a recurring schedule with computed runtime timestamps. Its params type is `BetaManagedAgentsScheduleParams`, described as a recurring schedule. Each of the two is a discriminated union, meaning a type whose variants are told apart by a tag, and cron is the only variant currently supported.